**My understanding is that a scheduled task in Claude Cowork only fires if at least one of my devices, phone or computer, is connected. Is that how remote sessions work too?**

No, remote sessions don't need any of your devices to be connected. Anthropic's July 7, 2026 changelog entry on Claude Cowork states: "Scheduled tasks run even when none of your devices is online." Your laptop can be closed and your phone offline, and the scheduled task still runs.

This goes along with Cowork sessions running remotely, a feature Anthropic announced as a beta when it brought Cowork to web and mobile. The rollout was to take several weeks, beginning with the Max plan.